The Anthropic Python SDK pattern for JSON outputs has four steps: define a Pydantic `BaseModel` class, create the client with `Anthropic()`, call `client.messages.parse()` with the class as `output_format`, and read `parsed_output`. JSON outputs are the structured outputs feature that sets the format of Claude's response, and `client.messages.parse()` is the recommended method for them.

```python
from pydantic import BaseModel
# ...


class ContactInfo(BaseModel):
    name: str
    plan_interest: str


client = Anthropic()

response = client.messages.parse(
    model="claude-opus-5-6",
    max_tokens=1024,
    messages=[
        {
            "role": "user",
            "content": "Extract the name and plan: John Smith is interested in our Enterprise plan.",
        }
    ],
    output_format=ContactInfo,
)

print(response.parsed_output)
```